A publisher generates long report drafts with an agent on a self-hosted Claude Managed Agents server. Having registered a model under a new ID, the developer asks how much output each call is allowed and where to change it.

The answer is the `max_tokens` field of the model's entry in `models.settings`, the settings-file map that changes or extends the server's model catalog. The server uses it as the `max_tokens` value of every call to that model. It can't be higher than the model's output limit.

An added model gets `64000` by default. That default does not apply when the ID consists of a known model's ID followed by a hyphen and more text. To use a different cap, the developer sets the field explicitly, staying within the model's output limit.